`resolved_by` on a Connector Request (beta Connectors API, Claude Enterprise only) names who made the decision that `status` reports. An `api_actor` stands for an Admin API key and carries `api_key_id`, prefixed `apikey_`; the key is named even after it is deleted. A `user_actor` stands for an owner in claude.ai and carries `user_id`, `name` and `email_address`. The field is null while `pending`, when the deciding owner has left the organization or deleted their account, or when Anthropic enabled the connector.